Teammates newly added to a tracker or other shared artifact in Claude all begin with the same role unless the user picks another level of access for them. That starting role is commenter. An artifact is an item that Claude creates from a chat, and the person sharing it can choose how much access each teammate has, from viewer to editor.